Prompt telemetry and policy engines are two uses of Inference hooks, which let a Claude Enterprise organization's AI security server see governed requests before inference and return allow or deny. As telemetry, the hook measures how the organization uses Claude at the moment of use. As a policy engine, it enforces the organization's own rules before inference, for example model allowlists, project-scoped restrictions, or working-hours controls.